**Q: I write Ruby, and my coworker tests everything with raw cURL. Will the `claude-api` skill help us with Managed Agents, or does that half cover fewer languages than the Messages API half?**

Both of you are covered, and the language list is the same for both halves. The `claude-api` skill, an open-source Agent Skill that supplies Claude with reference material for Anthropic's APIs, supports eight languages: Python, TypeScript, C#, Go, Java, PHP, Ruby and cURL.

All eight apply to the Messages API, and all eight apply to Claude Managed Agents, which is in beta. You can ask Claude for Ruby code that starts a Managed Agents session while your coworker asks for the cURL version.